The `config` argument of `anthropic_beta_environment` describes a Claude Managed Agents environment through nested keys. In Anthropic's Terraform provider, which is still in beta, `cloud`, then `networking`, then `limited` produces a cloud environment with limited networking. Three optional settings exist for it: `allowed_hosts`, `allow_package_managers` and `allow_mcp_servers`. Leave each one out unless the job needs it.

```hcl
resource "anthropic_beta_environment" "dev" {
  name   = "my-dev-env"
  config = { cloud = { networking = { limited = {} } } }
}
```